**Lookup tool returns in about two seconds. Worth making async?**

No. On the Claude Messages API, async tools let your application answer a call right away and deliver the real result later, and that later delivery usually costs another request and a response. When a tool returns in seconds, an ordinary tool result is simpler, so your lookup should stay as it is.

Async tools are intended for custom tools that take minutes. A test run, a build, and a job on another system are typical cases. With those tools, Claude would otherwise be unable to answer the user or do other work for the whole wait, which is the problem that async tools solve.